**Prerequisites for the Zoom Video SDK Windows samples**

The Zoom Video SDK Windows samples have three prerequisites for building, as listed in the Zoom plugin's samples reference. The first is Visual Studio, in either the 2019 or the 2022 version. The second is the Windows SDK at version 10.0.19041.0 or later. The third is the Zoom Video SDK itself, which is downloaded from the Marketplace. The samples themselves are in the official repository at https://github.com/zoom/videosdk-windows-rawdata-sample.